**Q: Org is linked. What's left before our engineers can start calling Claude under EFS?**

I'm writing the rollout checklist and don't want surprises on day one.

**A:** For the internal organization (the one for staff use of Claude), the remaining items are:

1. If Legacy zero data retention (Legacy ZDR) is being copied there, wait until it's on, because setting up EFS earlier stops the copy.
2. Set up Enterprise Frontier Safeguards (EFS, in beta) in a new workspace in that organization.
3. If you created the organization in the Verification Portal, give it its own credits or a contract. It can't send requests without one of them.
4. If you use US-only inference, confirm that each of its workspaces has that setting before sending requests.